**First time using prompt caching with Claude. I want the longer one-hour duration. Is that gated behind some beta opt-in?**

No beta opt-in is needed. A beta header is an extra request header that enables a feature still in beta, and the 1-hour cache duration for prompt caching did require one at first. Anthropic dropped that requirement on August 13, 2025, and from that date the 1-hour duration worked without a beta header. Sample code written before mid-August 2025 may still attach a beta header for one-hour caching, and you can leave that part out when you adapt it.